On a call with the Anthropic account team, a developer at a hearing-aid manufacturer is about to say that the company's existing Claude organization holds no health data, hoping to speed up access to a beta safeguards program for its firmware engineers. The company already has two arrangements with Anthropic: Legacy Zero Data Retention (ZDR) and a Business Associate Agreement (BAA).

He should not make that statement. A company with both Legacy ZDR and a BAA must not confirm that its current organization is free of protected health information (PHI). The rule covers both channels: the account team and the Verification Portal, Anthropic's site for applying to programs.

The route to Enterprise Frontier Safeguards (EFS), which is in beta, is to use it in a new organization instead of the current one.